**Q: New to benchmarking LLMs. I have three Claude models to choose from and care about speed. What number should I compare?**

Use seconds per completed task, measured on your eval (the test set that scores answer quality on your own workload). Put output tokens per task beside that figure for each Claude model.

Time to first token and output speed can mislead on their own. A model that writes quickly may produce several times as many tokens or take more calls, while a more capable one sometimes needs fewer turns. Timing the whole task captures those effects. The token column helps explain the result: it shows, for example, when a quick model lost its lead by writing far more.